Ibrahim's chat product lets each customer trust several sign-in issuers. Writing the handler for one-click linking from Claude, he appends the incoming URL to the existing list.

The setup endpoint of express admin setup for Enterprise Managed Auth (Claude Team and Enterprise plans) must replace the list. It accepts a `PUT` with `ema_issuer`, stores that value as the only trusted issuer of the token's workspace (the customer's tenant), turns on Enterprise Managed Auth, and returns the tenant ID as `aud_tenant` if the product uses one.

```http
PUT /ema/trusted-issuer HTTP/1.1
Host: auth.example.com
Authorization: Bearer setup-access-token
Content-Type: application/json

{"ema_issuer": "https://identity.anthropic.com/issuers/<issuer-id>"}

HTTP/1.1 200 OK
Content-Type: application/json

{"aud_tenant": "your-tenant-id"}
```

His consent screen says that approval replaces any current issuers. Administrators who need several issuers add the others in his product's admin settings.